**With the Vaadin plugin for Claude, do I have to ask for a theme check after changing styles?**

According to its Claude marketplace listing, you don't. The listing says of the Vaadin plugin: "Checks theme usage automatically after styling edits." The trigger is a styling edit, and the thing being checked is how the theme is used. Because the check is described as automatic, it follows the edit without a separate request from you. The same plugin also lists skills for Aura theming and visual design, so styling work in a Vaadin application is covered both by those skills and by the automatic check that comes after styling edits.